**How to check preserved thinking before moving a workload to AWS**

Before you move Claude traffic to Claude Platform on AWS or Amazon Bedrock, confirm that each model still has preserved thinking at the destination. That feature determines whether Claude can use thinking blocks sent back from earlier turns. It exists on select models only, and each platform has its own list.

1. **Inventory the workload.** Write down every model and whether it is called through the Messages API or Managed Agents.
2. **Place the Managed Agents rows first.** Preserved thinking in Managed Agents is listed for Claude Platform on AWS, the Claude API, and Claude Models on Google Cloud (Anthropic managed). Amazon Bedrock and Amazon Bedrock (bedrock-runtime) list it for the Messages API only, as do Claude Models on Google Cloud (Google managed) and both Microsoft Foundry hostings.
3. **Compare with Claude Platform on AWS.** Seven models qualify, identically in both APIs: Claude Fable 5.2, Claude Fable 5.1, Claude Opus 5.6, Claude Opus 5.5, Claude Sonnet 5.6, Claude Sonnet 5.5, and Claude Haiku 5.5. Flag any Claude Mythos row, since none is listed.
4. **Compare with Amazon Bedrock.** Its Messages API list is shorter: Claude Fable 5.1, Claude Opus 5.5, Claude Sonnet 5.5, and Claude Haiku 5.5. Amazon Bedrock (bedrock-runtime) is a separate platform with its own list, so don't apply these four to it.

As an illustration, a Messages API summarizer on Claude Sonnet 5.5 passes both steps 3 and 4. A Messages API code assistant on Claude Opus 5.6 passes step 3 but not step 4. An agent on Claude Fable 5.1 in Managed Agents fits Claude Platform on AWS, even though that model is on the Amazon Bedrock list, because step 2 rules Bedrock out.